`anthropic_beta_external_storage`, the Anthropic Terraform provider's resource for a bucket in the user's own cloud account that receives inference data from Anthropic, has two prerequisites. Anthropic has to enable External Storage for the organization first. In addition, creating the storage also activates it, so the bucket itself and Anthropic's access to that bucket need to be in place before the resource is created.